To see which Zoom Rooms exist, or to add a new one, a developer calls the same path with two different HTTP methods. Listing uses `GET` and adding uses `POST`, each on `/rooms` under `https://api.zoom.us/v2`. The Zoom plugin's Rooms reference, `rooms.md` in anthropics/knowledge-work-plugins under `partner-built/zoom-plugin/skills/rest-api/references/`, names these operations `listZoomRooms` and `addARoom`. That reference mirrors the official Zoom API Hub OpenAPI document and advises checking the API Hub operation page for exact scopes before implementation.

```
GET  /rooms   listZoomRooms   List Zoom Rooms
POST /rooms   addARoom        Add a Zoom Room
```